# Code review: summarizing subagent results in Python

A teammate submitted this helper for a Python Agent SDK application. It receives the `UserMessage.tool_use_result` dictionary of the built-in `Agent` tool, which runs subagents.

```python
def summarize(result):
    return {
        "run_tokens": result["totalTokens"],
        "models": result["modelsUsed"],
        "branch": result["worktreeBranch"],
        "thinking": result["usage"]["output_tokens_details"]["thinking_tokens"],
    }
```

**Comment 1: branch on `status`.** Only `"completed"` results describe a finished task. Background tasks return `"async_launched"`, and tasks sent to a cloud session return `"remote_launched"` with `sessionUrl` and `taskId`. Neither has `totalTokens`.

**Comment 2: `run_tokens` is mislabeled.** Claude Code takes `totalTokens` and `usage` from the subagent's last API request alone.

**Comment 3: `modelsUsed` is conditional.** It is set only if the model was swapped mid-run, and only on Claude Code v2.1.212 or later. It holds the models in order, with back-to-back repeats merged, and `async_launched` results can carry it too.

**Comment 4: worktree keys can be absent.** `worktreePath` locates an isolated worktree that Claude Code kept. `worktreeBranch` is there when Claude Code made that worktree with git.

**Comment 5: guard the thinking count.** `output_tokens_details` needs SDK v0.2.136 or later (bundling Claude Code v2.1.228), and its `thinking_tokens` is the thinking share of the final request's output tokens. The neighboring `fallback_credit` key needs SDK v0.2.162 or later (bundling Claude Code v2.1.285).

Revised version:

```python
def summarize(result):
    if result["status"] != "completed":
        return {"status": result["status"]}
    details = result["usage"].get("output_tokens_details") or {}
    return {
        "final_request_tokens": result["totalTokens"],
        "models": result.get("modelsUsed"),
        "worktree": result.get("worktreePath"),
        "branch": result.get("worktreeBranch"),
        "thinking": details.get("thinking_tokens"),
    }
```